`CLAUDE_CONFIG_DIR` is the variable behind the exception to shared profile resolution among Anthropic's tools. Claude Code and the Claude Agent SDK normally resolve stored credential profiles the way the `ant` CLI does. They stop doing so when two conditions both hold: `CLAUDE_CONFIG_DIR` is set, and that directory has a profile of its own, whose name is `claude-code-` followed by eight characters.